**Telling a tool request from a finished answer**

Two calls to `client.messages.create` answered the population question in the April 3, 2024 Claude Cookbook recipe for the Wolfram Alpha LLM API, whose Python code uses the model `claude-haiku-5-5`. The first call ended with Claude asking for the `wolfram_alpha` tool, which the code detects this way:

```python
if message.stop_reason == "tool_use":
    tool_use = next(block for block in message.content if block.type == "tool_use")
```

Once the application returned the tool's output in a `tool_result` block, Claude replied with a single text block giving the answer, and the printed stop reason for that second reply was `end_turn`.